**Q: I figured I'd call `joinSession` first, make sure it succeeded, and only then hook up my event handler. That's fine with the Zoom Video SDK on Windows, isn't it?**

No, the order should be reversed. The Zoom plugin's Windows Session Join Pattern, in Anthropic's knowledge-work-plugins repository, registers the delegate before joining. The delegate is your event handler: a class derived from `IZoomVideoSDKDelegate`, named `MyDelegate` in the example. It is attached with `g_sdk->addListener(new MyDelegate())`, where `g_sdk` is the `IZoomVideoSDK*` pointer, and `joinSession` is called afterward with the filled session context. The example labels the opposite order wrong because callbacks will be missed.

```cpp
// CORRECT
g_sdk->addListener(new MyDelegate());
g_sdk->joinSession(context);

// WRONG - callbacks will be missed
g_sdk->joinSession(context);
g_sdk->addListener(new MyDelegate());  // Too late!
```